A network change cut off the service where an inventory-forecasting startup keeps its encryption key. Requests to its Claude Platform workspace began failing, and the lead developer drafted a plan to rebuild the stored data, fearing it had been damaged.

The plan can be shelved. The workspace uses a customer-managed key (CMEK): Anthropic encrypts the data with a key that lives in the startup's own key management service. Enterprise Frontier Safeguards (beta) is one way to obtain it. An outage of that service leaves everything already stored exactly as it was. What changes is readability. Once the key stops working, Anthropic can't decrypt the data it protects until the service is reachable again.

Restoring access to the key management service is the action to take. The outage does affect new records: any that Anthropic can't encrypt during it aren't kept.